An administrator using Claude on Google Cloud (Anthropic managed) tests an external key with a token printed by `gcloud auth application-default print-access-token`, which takes the place of an Anthropic API key. The URL also names the Google Cloud project:

```bash
curl https://claude.googleapis.com/v1/projects/$ANTHROPIC_GOOGLE_CLOUD_PROJECT/locations/global/claudeOrganization/invoke/v1/organizations/external_keys/$EXTERNAL_KEY_ID/validate \
    -X POST \
    -H 'Content-Length: 0' \
    -H 'anthropic-version: 2026-10-21' \
    -H "Authorization: Bearer $(gcloud auth application-default print-access-token)"
```

This command is the Google Cloud form of Validate External Key, from the beta organization API.